**Decision Guide: Four Questions from the Datadog Team on Agentic Coding**

Datadog built Temper, a kernel that takes specifications written by agents, verifies them and deploys the running system. Anthropic's July 21, 2026 article on Temper lists the Datadog team's best practices as four questions.

**1. Is the real bottleneck generation or verification?**
Assume it is verification. Agents already write code faster than any team can review it, and the failure modes pile up in the gap between what has been generated and what has been proven. The team recommends investing in that gap, not in more throughput.

**2. What should the agent actually emit?**
The answer depends on the kind of work. For control logic, the agent should emit specs and not code. For arbitrary code, the team recommends proof carrying. Compilation and proof belong outside the LLM: hand the spec to a deterministic kernel, so that the artifact that gets verified is also the artifact that runs.

**3. Is the control logic explicit, or scattered across the codebase?**
If it is scattered, pull the state machine (the system's states and transitions) out of routes, service methods and background jobs and make it data. Datadog's recommended form is a transition table that an agent can read, modify and hot-reload under policy.

**4. Can a human hold each artifact in their head?**
When the answer is no, the team warns, "you're back where you started." Every generated piece should stay small enough for a person to reason about.